An IT administrator, Devon, gets a request from engineers who want the Claude Code sandbox to stop restricting files. He reasons that the network is already locked down, so opening the disk seems harmless.

The key in question is `sandbox.filesystem.disabled`, which skips filesystem isolation while keeping network isolation, and his reasoning has a gap. With the key on, a sandboxed command can write to any location the user can write to. That includes shell startup files, executables on `$PATH`, and `~/.claude/settings.json`. By changing such files, a command can widen its own access.

Turning on the `allowManagedDomainsOnly` setting does not remove this risk. Devon should therefore allow `sandbox.filesystem.disabled` only for workloads the team trusts, and otherwise leave it at its default of `false`, where filesystem isolation stays on.